Long tasks in Claude Code, such as a refactor, do not have to be watched until they end. A user can kick off the work, leave it running, and receive a desktop notification at the moment it is done. The notification is something the user sets up, and the Claude Code feature to configure for it is a Stop hook.